**Does a `role: "system"` message inside `messages` get special treatment when the Claude API compacts, the way the top-level system prompt sits outside the history?**

It doesn't. A mid-conversation system message is an entry in `messages`, so when it falls within the summarized turns, compaction (beta header `compact-2026-09-04`) summarizes it with everything else. After that, its text instruction stops applying, and so does any per-message effort level it set. If turn 12 said "reply in French" and turn 12 was summarized, that instruction is no longer in force.

You can restore it. State the instruction, effort level or tool change again in a new `role: "system"` message, placed directly after the new `user` message of your next request.